**A reminder after every tool result can be ignored**

An agent might append the same reminder, such as "Run the linter before you report that a task is done," each time a tool returns. That frequency can backfire on the Claude API: instructions arriving after every single tool result can be taken for a prompt injection and disregarded, even though the developer wrote them. The model with this behavior is Claude Sonnet 5.5. With it, avoid sending a turn-scoped system message (beta, marked `clear_at: "next_user_message"`) following every round of tool results.